**I've polished my prompt for days: "read the sales CSV, query our CRM, file a summary ticket." With instructions that precise, a Claude Managed Agents session can't really fail, can it?**

It can, because a clear ask doesn't supply resources. When a tool, credential, data mount or piece of context is missing, the session discovers the gap mid-run, then flails and gives up.

Reconcile the task against the setup before creating the session:

- Every action maps to a configured tool or MCP server. Here that means reading the file, querying the CRM and filing the ticket.
- Every MCP server has a credential in a vault, attached to the session through `vault_ids`.
- Every referenced file or host is mounted or reachable, including the CSV and the CRM host.